How much of a large Java codebase is touched by the new rule that requests must have an address? The lead developer of a veterinary clinic's discharge-note writer needs an estimate, and there are dozens of places that call Claude through the SDK client.

Those call sites are unaffected. In the Claude API Java SDK release for API version `2026-10-21`, `HttpRequest` requires a base URL, but the requests that the SDK builds always carried one already. The rule matters only where your own code constructs an `HttpRequest`, typically in a test for an interceptor (a hook that processes outgoing requests).

Searching for `HttpRequest.builder()` finds the candidates. Each one needs a base URL, or `build()` throws an `IllegalStateException` where v2 returned a request with a `null` base URL:

```java
HttpRequest request = HttpRequest.builder()
    .method(HttpMethod.GET)
    .baseUrl("https://api.anthropic.com")
    .build();
```